When a Claude workspace doesn't override a limit, the number that it inherits is the organization's, and a default workspace listing won't display it. Claude Platform's Rate Limits API gives two routes to that number. You can read the organization-level values directly by querying the organization endpoint. Alternatively, stay on the workspace list endpoint and ask for inherited values next to the overrides by passing the query parameter `include_inherited=true`.